**History first or stream first?**

*It felt natural to me to load past events, then subscribe to new ones. For a Claude Managed Agents session in Python, does the order matter?*

Reverse it. Whether you are connecting for the first time or reconnecting, open the event stream and only then list the history, so that no event falls into the gap between the two calls. With the async Python SDK's beta sessions API:

```python
sessions = AsyncAnthropic(max_retries=10).beta.sessions

async with await sessions.events.stream(session.id) as stream:
    async for event in sessions.events.list(session.id):
        track(event)
    async for event in stream:
        track(event)
```

Note the `async with await` form for opening the stream. `track` stands for your event handler; in Anthropic's reference tool loop it skips any `event.id` already recorded as processed, so repeats are ignored.